Nadia leads support engineering at a small accounting software firm. While debugging a browser session, she finds a drag that she didn't expect and asks who requested it: the model itself, or some tool working for the model.

Browser tool use blocks in the Claude beta Messages API can carry that answer. A tool use block is the object that records one tool call, and types such as `BetaBrowserLeftClickDragToolUseBlock` and `BetaBrowserLeftMouseDownToolUseBlock` include a field named `caller`, of type `BetaToolUseCaller`. It states which party invoked the tool call: the model directly, or a server tool on the model's behalf. Nadia can look at `caller` on the `left_click_drag` block in question. The field is optional, so her debugging code has to allow for blocks in which it is absent.